A podcast producer is planning the launch of a new show. He hopes one assistant can write the promotion and also create cover art, a short teaser clip and a spoken trailer.

Helena by Enrich Labs will not cover the second half of that list. The listing for this Claude marketplace plugin says: "The connector does not provide AI image, video, or audio generation." Cover art is an image, the teaser is video and the trailer is audio, so all three fall under the exclusion.

Other parts of the launch do fit what Helena offers. It drafts, schedules and publishes posts for Instagram, TikTok, LinkedIn, X and Facebook, drafts or publishes landing pages, and launches ad campaigns when requested. He needs another way to make the art, clip and trailer.